**Q: I'm new to Prefect and heard the Claude plugin can also look things up in Prefect's docs, not just read my runs. Is that right?**

Yes. Among the 15 tools in the Prefect plugin's Claude marketplace listing, two are documentation tools: `docs_search_prefect` and `docs_get_release_notes`. They correspond to the listing's description of searching current Prefect documentation and release notes. That means one plugin lets Claude both inspect your workflows in Prefect Cloud, with tools such as `get_flow_runs` and `get_flow_run_logs`, and consult Prefect's current docs or release notes. The plugin's hosted tools, these two included, are read-only.